If `claude-opus-5-5` refuses partway through a turn, that turn can still be picked up by a different model. An application with Resumable Messages enabled sees `stop_reason` set to `refusal`, leaves any tool calls in that response unexecuted, and inspects the resumption type in `stop_details`. Besides `available` and `unavailable`, a refusal can produce `available_on_other_model`. The process by which a second model takes over is called fallback. Resumable Messages is a Claude API beta that uses the header `resumption-2026-10-08`, and on Amazon Bedrock it is not offered in AWS GovCloud.